Asked what a machine stoppage cost at a plant with no hourly rate on record, Claude is told to give the downtime in minutes and hours, name the missing rate and both ways to set it, and go no further. "Never reach for an industry figure" is the rule in the Claude for Manufacturing breakdown-diagnosis skill. Where a rate exists, `MFG_DOWNTIME_COST_PER_HOUR` takes priority when set, followed by a confirmed plant profile rate and lastly a labelled placeholder in that profile. The cost is hours times that rate, presented as an internal figure alongside its source.